**`Anthropic request failed with ...`**

This error is raised by the Rust client in the Model Context Protocol (MCP) "Build an MCP client" tutorial when Anthropic's Messages API returns a non-success status. The status comes first and the response body follows it. The body names the cause, such as an invalid key or insufficient credits. The message is built like this:

```rust
if !status.is_success() {
    bail!("Anthropic request failed with {status}: {body}");
}
```